Compliance API calls are answered without regard to who can open the Security posture page in claude.ai. Roles such as **Owner** or a custom role with **Can view** or **Can manage** decide what a member can do on that page, but the API checks no member's page access when it responds. The page's on or off state is a separate matter: while the page is off, the Security posture endpoint returns 404 for the organization.